# Design Note: What Promotion to Core Changes for an MCP Extension

**Background.** In the Model Context Protocol (MCP), an extension is optional. Peers signal support by placing the extension's identifier, for example `io.modelcontextprotocol/ui`, in the `extensions` field of their capability declarations, and clients and servers each do this in their own declaration. A Standards Track SEP, a proposal to change the core specification, can promote an extension into the core. Call the protocol revision that contains the promotion R.

**Requests that declare R or later.** For these requests the feature is simply core behavior. Advertisement stops being the deciding factor: the feature applies whether the identifier appears in `extensions` or is absent from it.

**Revisions earlier than R.** Promotion does not reach backward. On an earlier protocol revision, the final revision of the extension continues to apply, so the feature there remains an extension.

| Protocol revision in use | What defines the feature |
| - | - |
| R or later | The core specification, advertised or not |
| Earlier than R | The extension's final revision |

**Consequence for clients.** A client that still supports revisions earlier than R should keep advertising the extension after promotion. The entry makes no difference to whether the feature applies on R or later, and it is still how support is signaled on the older revisions.

**Consequence for the repository.** Official extensions live in repositories with the `ext-` prefix, where the directory `specification/experimental/`, `specification/beta/` or `specification/stable/` shows the stage. A promoted extension's specification moves to `specification/archived/`, and that move happens once R is released. Anyone maintaining support for earlier revisions finds the text there after that point.